**Q: If I put `cost: 2` in my Claude Approvals classifier's budget, I'm guaranteed never to pay more than $2 a run, correct?**

No, the figure isn't a hard billing ceiling. Claude Approvals (public beta for Team and Enterprise plans) stops a classifier run when its estimated spend reaches the `cost` set under `budget` in `def.yml`, and the actual bill can be higher than that number.

A value that low has another drawback. With `cost` under $5, a run on a large pull request can stop before it answers, and a condition that reads the classifier then sees `incomplete`. The key takes whole US dollars and defaults to `10`, which is also the maximum. A budget of $5 looks like this:

```yaml
budget: { time: 300, cost: 5 }
```